Moving a Claude API client from an Azure VM to App Service changes where it gets its managed identity token. The Azure Instance Metadata Service (IMDS) that served the VM is unreachable there, as it is on Functions and Container Apps. On those platforms the request uses `api-version=2019-08-01` and carries an `X-IDENTITY-HEADER` header whose value is taken from `IDENTITY_HEADER`. The URL to call for the Microsoft Entra token is read from an environment variable, `IDENTITY_ENDPOINT`.